The settle event list in Claude Managed Agents has four members: `user.tool_confirmation`, `user.tool_result`, `user.custom_tool_result` and `user.interrupt`. Each resolves work in progress and starts nothing new, and a session at its budget cap accepts these events only. `user.message`, or any other event that starts new work, receives a 400 that names the list. One caveat applies to `user.interrupt`: sent while all threads are paused at the cap, it is accepted but ignored, changes nothing and never shows up in the event list.